An operations engineer at an online furniture retailer is tidying the AWS account and removing keys that no internal service seems to use. One has the alias `anthropic-cmek`. He assumes Anthropic could restore any affected data if he guesses wrong.

That assumption is false. The key is a customer-managed encryption key (CMEK), created in AWS KMS and added in Claude to protect the retailer's Claude data. If a CMEK key is deleted, Anthropic can't recover the data it protects. This holds on Claude Platform, where the key is attached to a workspace, and on Claude Enterprise, where it covers the whole organization.

Moving to a different key first isn't an option either, since neither product lets you remove or replace a key once it's attached or, on Claude Enterprise, added. The engineer should take this key off the cleanup list.